The `.thinking(...)` builder call in the Claude API Java SDK is optional for Claude Opus 5.6, Claude Sonnet 5.6 and Claude Opus 5.5, since thinking on these models is always on. Skipping it and passing `ThinkingConfigAdaptive` produce the same result. Two other configs are rejected with a 400: `ThinkingConfigDisabled`, whatever the effort level, and a thinking budget (a fixed token count for reasoning).

```java
MessageCreateParams params = MessageCreateParams.builder()
    .model("claude-opus-5-6")
    .maxTokens(16000L)
    .addUserMessage("What is 27 * 453?")  // thinking is on with no .thinking(...) call
    .build();
```